Marisol translates product manuals as a freelancer, and every Monday she pastes the same two pages of terminology rules and formatting steps into a new chat with Claude. She pays for no subscription and assumes that a lasting fix is reserved for business customers.

Skills in Claude fit her problem. A skill extends Claude's capabilities by giving it access to specialized knowledge and workflows, such as her rules and steps. Skills are available on the Free, Pro, Max, Ultra, Team, and Enterprise plans, so her Free plan qualifies. The one requirement is that code execution is enabled, which she checks under Settings > Capabilities.

Her brother, a developer, can use skills outside the app. They are available in Claude Code, and they are in beta for all API users who use the code execution tool.